The LSEG Connector, listed in the Claude marketplace for access to London Stock Exchange Group's financial market data, has four curve tools in its listing, and each identifier ends in `_curve`:

```
interest_rate_curve
credit_curve
inflation_curve
fx_forward_curve
```

Going by their names, they cover interest rates, credit, inflation and foreign exchange (FX) forwards.